**Q: A script inside one of our Claude Code sessions calls the Claude API and gets a 403: "Access restricted by network policy. Contact IT Administrator." I am the IT administrator. What's blocking it?**

If the session runs behind the self-hosted Agent Proxy, the proxy your organization runs for its sessions' traffic, look at whose API key the script uses. One cause of `Access restricted by network policy. Contact IT Administrator.` is a program in the session calling the Claude API with a key from another organization. That organization's keys have to be allowed through the Agent Proxy, using the procedure for allowing API keys from other organizations. Allowing them still doesn't enable web fetch, URL sources, or MCP servers for a program that calls the API with its own key.